**The 1,000-character threshold for commands shown to Claude**

To save context, Claude Code 2.1.321 stopped showing Claude the full text of very long commands in two places. A command that runs past 1,000 characters appears with just its beginning and its ending. The two places where this shortening happens are the notifications for background commands and the results of TaskStop.